An IT administrator at a logistics firm has two tickets from developers who tried to continue older conversations stored on a remote server. One saw `Couldn't resume that session.` The other saw `This session can only continue on Amazon Bedrock.`

Both errors come from `/resume` in a Claude Desktop SSH remote session, and both lead to the conditions for resuming. For `Couldn't resume that session.`, the administrator checks those conditions. For the Amazon Bedrock message, the administrator checks three things against them: that the device, the host, and the session file each still meet the conditions. The details of that second error read:

```text
Claude Code wasn't started, because this session can only continue on Amazon Bedrock.
```

For a Linux or macOS host, `main.log` in the device's logs directory also records whether the host qualifies for resuming.